**Q: If I block a directory from `/cd` in Claude Code, can someone get around it by pointing `/cd` at a symlink that leads there?**

No. A `Cd(<path-pattern>)` deny rule blocks targets that match the pattern, and Claude Code checks every spelling of the target against it, including each symlink hop the target resolves through. A rule written for one path therefore also blocks any target that resolves to that path.

If you'd rather turn the command off altogether, use a bare `Cd` deny rule, which disables `/cd` entirely:

```json
{
  "permissions": {
    "deny": ["Cd"]
  }
}
```

Keep in mind that `Cd` rules apply only when a user runs `/cd`. Claude can't call `Cd` as a tool.